**Does auto mode in Claude Code just approve everything?**

*A coworker told me it's the same as having no permissions at all, and that I'd need to restart to leave it.*

Neither claim is right. Auto mode is a permission mode in which Claude makes permission decisions on your behalf, but it doesn't wave everything through. Classifiers evaluate each action before it runs. Operations judged safe are auto-approved, and risky ones still get flagged.

No restart is needed to change your mind, either. Press Shift+Tab to switch permission modes at any time during a Claude Code session.